A green self-test gives an executor model no grounds to dismiss advice; it suggests the test isn't checking what the advice checks. A step that fails in practice, or a file or paper that contradicts a specific claim, does justify adapting. When retrieved data and the advisor disagree, one extra reconcile call asking which constraint breaks the tie is cheaper than committing to the wrong branch, and switching silently is ruled out. Claude Haiku 4.5 receives these rules through the Haiku coding block for the Claude API's advisor tool (beta).